Payments of USD 600 or more for services are what call for a Form 1099-NEC in one Anthropic sample covering tax year 2024. A vendor can drop off the list on two grounds shown there: FedEx was paid only USD 320, which is under the threshold, and its payments were for goods and shipping, which the sample notes as exempt. The rule and the FedEx exclusion appear in the year-end 1099 worked example of tax-season-organizer, a Small Business plugin skill whose sample output is marked as not tax advice.